Which format describes the input of a tool that Claude can call from TypeScript? There are two choices, because the Anthropic TypeScript SDK accepts Zod schemas and JSON Schemas in the helpers that create and run tools for the Messages API. Choosing Zod means importing `z` from the `zod` package to write the schema, and importing the beta helper `betaZodTool` from `@anthropic-ai/sdk/helpers/beta/zod` to wrap it in a tool.

```typescript
import { z } from "zod";
import { betaZodTool } from "@anthropic-ai/sdk/helpers/beta/zod";

const greetTool = betaZodTool({
  name: "greet",
  inputSchema: z.object({ person: z.string() }),
  description: "Greet a person by name",
  run: (input) => `Hello, ${input.person}`
});
```